**Keeping an unsupported constraint as a field description in Rust**

A schema generated at runtime or taken from an OpenAPI spec can contain constraints that Claude's structured outputs do not support, `minimum` among them. A request with unsupported schema features fails with a 400 error. Deleting them by hand is one fix. The Claude Rust SDK offers another, which relocates those constraints into the descriptions of the fields:

```rust
// A property with a constraint the API does not support
let quantity = json!({ "type": "integer", "minimum": 10 });
```

To get that relocation, run the complete raw schema through `anthropic::json_schema::transform()` before sending the request.